**Q: One of our portfolio companies tried an automation pilot a while back and it fizzled out. My guess is that the ai-readiness skill would want to dig into what went wrong before suggesting the same idea again. Am I reading it correctly?**

That reading is correct. The ai-readiness skill, a portfolio scan for AI opportunities in the private-equity plugin of Anthropic's financial-services GitHub repository, includes the note "Failed pilots are signal." If a portfolio company's management already tried something and it didn't stick, the skill instructs Claude to find out why before proposing the same thing again. The instruction doesn't ban the idea outright. It makes understanding the earlier failure a step that comes before any repeat recommendation.